The HTTPS front end for Claude apps gateway on Google Cloud is a component that you provide. With Cloud Run, it is an internal Application Load Balancer placed in front of the service. The example deployment configures the gateway for that load balancer but does not create it. With GKE, the front end is an internal GKE Ingress of class `gce-internal`. The external Ingress class `gce` is unsuitable, because it provisions a public forwarding-rule address, and the private-network check on `/login` rejects that address.